**No label answer from Anthropic on an upload (Inference hooks)**

Certain upload routes don't read Microsoft Purview labels at all, and on other uploads the read can be skipped, fail, prove unreliable, or run past its 1-second wait. An AI security server for Inference hooks, a Claude Enterprise feature, learns this from the file frame that a beta file check sends. The route case has `reason` `not_supported`, the timeout has `time_limit`, the skipped, failed, and unreliable cases share `failed`, and anything left over is `null`. All of them fall under one `sensitivity_labels.type`, which is `not_checked`.

```json
{ "type": "not_checked", "reason": "not_supported" }
```